When enabled, the Explanatory Output Style plugin for Claude Code automatically adds instructions at the start of each session. According to its README in Anthropic's `anthropics/claude-plugins-official` repository, those instructions encourage Claude to do three things:

1. Provide educational insights about implementation choices
2. Explain codebase patterns and decisions
3. Balance task completion with learning opportunities

The plugin recreates the deprecated Explanatory output style.